An individual Claude for Teachers account is a free Claude for Teams plan for verified educators, but it does not expose everything a Team plan has. The features turned off are billing and seat purchasing, member invitations and management, roles and permissions, single sign-on (SSO) and domain capture, spend controls, usage credits, and premium seats. Questions about these accounts go to Anthropic's Support team.